Claims by AIG Assist is the tool through which the insurer AIG extended Claude to its claims organization. Anthropic's case study on AIG reports two results from early pilots. The time that AIG takes to respond to clients after a claim is filed dropped from days to hours, and coverage reviews went from hours to minutes. AIG's tool for underwriting is called Underwriting by AIG Assist.